**Scheduled deployments in Claude Managed Agents**

Scheduled deployments are the native cron feature of Claude Managed Agents, launched around June 2026. A deployment starts sessions (running agent instances) on its own according to a recurring cron schedule, so no external scheduler is needed. Deployment IDs begin with the prefix `depl_`. Each organization can have up to 1,000 deployments, and going beyond that number means contacting support.